After some weeks of letting an automated reviewer only comment, Priya's team at a bicycle rental startup turns on its stricter setting. The next morning a check is red and suggested changes appear that nobody had asked for.

Both follow from enforce mode in the pull request review crew from anthropics/claude-quickstarts. In enforce mode the crew offers fixes unless they are turned off with this setting under `[review]`:

```toml
offer_fixes = false
```

The check fails on a finding at or over the score line, the threshold that a finding's score is compared with. It follows the exit code of the crew's command line:

- 0: nothing found
- 1: a finding
- 2: stopped
- 3: the cap

In observe mode, which the team used before, the check stayed green whatever the crew found.